The review of shell commands in Manual mode is a check that the inference provider performs for sessions in the Claude tab of Claude Desktop on 3P, version 19.39161.1 or later. If the review flags a command, that command doesn't run. Claude doesn't ask the user about it, so a flagged command brings up no approval request.